**Recording running totals each time an agent stops**

To store a usage record at every pause of a Claude Managed Agents (beta) session, an application can capture the event that arrives right before the session goes idle. It is emitted for any stop reason, `budget_reached` included, and is readable from the session stream or the events list. Its figures are cumulative: tokens, `list_cost`, `active_seconds`, and request counts under `server_tool_use` (Java and PHP `serverToolUse`, C# and Go `ServerToolUse`). A budgeted session's `budget` is included too. This event is `session.usage`.